**`ip_allowlist_too_many_ranges` on a write that adds five entries. Why?**

Your list is at or near its cap. A Claude IP allowlist holds 1,000 ranges, and the Admin API (beta) returns 400 `ip_allowlist_too_many_ranges` when a write would grow the list past that limit. The refused request saved nothing.

If the five entries replace ranges that are in use, you'd normally keep old and new together until the traffic has moved, and a full list has no room for that. Make space first in one of two ways: remove ranges that nothing uses, or combine several ranges into one broader range. A combined range that you add can be no broader than `/8` for IPv4 or `/32` for IPv6.